People who cannot pay for a lawyer can sometimes get free help from a law school clinic, where clinical professors oversee law students working on matters such as housing, immigration, civil rights, family law, criminal defense and consumer protection. Anthropic publishes a plugin aimed at these institutions. It is called Claude for Law School Clinics and lives in the `legal-clinic` folder of the anthropics/claude-for-legal repository on GitHub.